# What a CAISey read passes on and what it leaves behind

An answer from CAISey, CAIS's assistant, contains more than the figures requested. The file `providers/cais/ask-caisey.md` in Anthropic's Claude for Financial Advisors plugin tells Claude how to treat each extra part when it reports the result of a read, meaning a query made through the `ask_caisey` tool.

| Part of the answer | Treatment |
| --- | --- |
| A closing question that offers more detail or another search | It is not answered. |
| A line on how the information may be used, such as that it is not advice | It is not a field and goes nowhere in what is returned. |
| A figure's qualifier, such as an as-of date or that a total is an estimate | It stays with the figure. |
| A number on the sentence or row that supplied a value | Its citation follows the value, with every page listed. |
| The link to the thread | Its whole address is returned under `sources:`. |

The only question from CAISey that a read replies to is the one asking which household is meant.

A citation takes the form `[CAIS citation cite_0f3a9b27: Harbor Point Credit Fund - Offering Package.pdf, page 12]`. A document may shorten the file name, but CAIS's name, the citation id and the page always remain so that a reader knows which system to check and where. Values from unnumbered sentences have no citation.

The link, under members.caisgroup.com/caisey/, leads to the full session transcript with citations and data visualizations, and is where the advisor finds what the thread said. It is written once per thread as `CAISey session: <the address>`, whatever status the read returns. A read that a skill makes without a dispatch puts it where that skill says a source link goes.